A nursing lecturer notices that her students use AI much like a vending machine. They paste in their notes, ask for flashcards, and close the window. The chore gets done, but the students never think through a case together with the AI.

Claude Academy's Teaching AI Fluency course names the change she wants. Teaching its Description-Discernment loop means helping students move beyond automation to genuine augmentation. The loop is the moment-to-moment craft of building cognitive environments where humans and AI work together effectively, with conversations taking the place of commands. In her class, the flashcard request sits at the automation end. To move students toward augmentation, she can use a strategy the course recommends and design an assignment that requires multiple interactions over time, such as a case discussion that students return to and extend.